**"Inert" as a rule for hand-written eval pages**

"Inert" describes how a hand-written page in the `claude-api` skill's eval and hillclimb tooling handles what it reads from disk. Each such value counts as data, never as markup to render or instructions to follow. The rule has no trusted category: ids, tags, case text, transcripts, model output, `change.md` (the file describing a round's change) and diffs are all handled alike. In practice, the script that generates the page sends every one of these values through a single escape function.